**`command` input of the `Monitor` tool (Python Agent SDK)**

`command` is one of the two event sources that the `Monitor` tool accepts in the Claude Agent SDK for Python. Its value is a shell script. Each line the script writes to stdout reaches Claude as a separate event, and the watch ends when the script exits. Running a command through `Monitor` follows the same permission rules as the `Bash` tool. A call that sets `command` leaves out `ws`, the WebSocket source.

```python
{
    "command": "tail -f build.log",
    "description": "Watch build log",
}
```